**What does a basic schema for Claude look like?**

*Total beginner here. I want Claude to pull a name, an email address, the plan someone likes and whether they asked for a demo out of an email. What do I write?*

Use structured outputs, which make the Claude API's response follow a JSON schema sent in `output_config.format`. A schema for your case has four top-level keys:

```json
{
  "type": "object",
  "properties": {
    "name": {"type": "string"},
    "email": {"type": "string"},
    "plan_interest": {"type": "string"},
    "demo_requested": {"type": "boolean"}
  },
  "required": ["name", "email", "plan_interest", "demo_requested"],
  "additionalProperties": false
}
```

`type` declares an object, and `properties` defines three strings and one boolean. The `required` list names all four fields. Set `additionalProperties` to `false` here and on any other object you add later.